The `between_tools` mode belongs to Claude Sonnet 5.5, where it stands in for `thinking: {type: "disabled"}`. The model does not think before responding, and the short updates it writes between tool calls are returned as thinking blocks. Effort must be `high` or below, and `display`, `budget_tokens` and `block_binding` cannot sit beside it. Any other model returns 400 `"thinking.type.between_tools" is not supported for this model.`

```json
{
  "model": "claude-sonnet-5-5",
  "max_tokens": 1024,
  "thinking": {"type": "between_tools"},
  "output_config": {"effort": "high"},
  "messages": [{"role": "user", "content": "List the open tickets."}]
}
```